To find out what an existing Claude Tag Slack channel stores before Terraform changes anything, import the channel first and then run a plan. The step matters because the first apply clears a stored `enabled`, `instructions`, `model`, `environment_id` or `guest_policy` that the configuration omits. Keeping one of those values means writing it into `settings`. This is the procedure documented for `anthropic_beta_claude_tag_slack_channel` in the Anthropic Terraform provider.